Every night, a property management script has Claude write inspection reports as Word documents. The developer already holds an identifier for each generated report and wants the documents in a local folder under their proper names, without inventing labels like report1 and report2.

Two Files API calls and one write do this. The reports come from Agent Skills, which are folders of instructions, scripts and resources that run through the code execution tool in the Claude Messages API and return a `file_id` per created file. In the Anthropic Python SDK, `retrieve_metadata` supplies the file's name, `download` supplies its content, and `write_to_file` stores that content on disk:

```python
client = anthropic.Anthropic()

file_metadata = client.files.retrieve_metadata(file_id=file_id)
file_content = client.files.download(file_id=file_id)
file_content.write_to_file(file_metadata.filename)
```

Passing `file_metadata.filename` to the write call saves each inspection report under the name recorded in its metadata. The script repeats these three calls for every `file_id`.